`version` is a number that Claude Managed Agents (beta) adds to each agent, the reusable configuration that sessions reference by ID. The response to creating an agent shows `"version": 1`. After that, the number increments each time an update changes the agent. An agent that has been changed by two updates since creation is therefore at version 3.